**Interview question: "Your prompt edit gained three points. Do you ship it?"**

*Setup given to the candidate.* A team is hill-climbing a Claude-powered app, meaning that it edits the app in rounds and scores each variant on a fixed eval. The tuned prompt synthesizes a corpus, and the eval scores reads against that corpus. The edited prompt scored three points above baseline. Each prompt was built once.

*Weak answer.* "Three points is outside the rescoring noise, so yes."

*Strong answer.* "I can't tell yet. A stochastic generation step sits between the prompt and the score, so two builds from the very same prompt may score differently. I need to know by how much. I would regenerate the baseline corpus two or three times without touching the prompt, then score each build identically. The spread among those no-change rebuilds is the bar, and a single edit's effect has to clear it. This measurement belonged before round 1."

*Follow-up: "Is that spread ever big enough to matter?"*

"It has been. In one climb, three builds of an unchanged prompt covered a range of ~7 points, while rescore noise on the train mean was near ±1.4. The team had compared every edit with one baseline build, and the loop couldn't separate any edit from the default. Against a spread like that, three points would prove nothing."

*Follow-up: "When does this check apply?"*

"Whenever the scored artifact is generated from the tuned one. A memory store or a retrieval index built by the prompt under iteration raises the same issue as this corpus."